**InvokeModel over raw HTTP: host, path, signing scope and body**

InvokeModel is the Amazon Bedrock API on `bedrock-runtime` that a raw HTTP client calls through a URL ending in `/invoke`. For Claude's US regional endpoint, `us-west-2` appears twice, once in the host name and once in the `--aws-sigv4` signing scope. The model ID `us.anthropic.claude-opus-5-6` sits in the path. The JSON body holds `anthropic_version`, `max_tokens` and `messages`.

```bash
curl https://bedrock-runtime.us-west-2.amazonaws.com/model/us.anthropic.claude-opus-5-6/invoke \
  --aws-sigv4 "aws:amz:us-west-2:bedrock" \
  -u "$AWS_ACCESS_KEY_ID:$AWS_SECRET_ACCESS_KEY" \
  -H "x-amz-security-token: $AWS_SESSION_TOKEN" \
  -H "content-type: application/json" \
  -d '{
    "anthropic_version": "bedrock-2023-05-31",
    "max_tokens": 1024,
    "messages": [{"role": "user", "content": "Hello, world"}]
  }'
```